**I need to fix a tool's description while a long conversation is running. Do I have to rebuild the whole cache?**

*My understanding is that any tool change on the Claude API invalidates everything cached.*

That is true when you modify the `tools` array, since changed tool definitions invalidate the tools, system and messages caches. A second route exists: leave `tools` untouched, append a mid-conversation system message (`{"role": "system"}`), and put the new or revised definition in a `tool_addition` block inside it. The same block serves for adding a brand-new tool.

Three conditions apply. The model has to support mid-conversation system messages (Claude Sonnet 5 does not), the request needs the `inline-tools-2026-09-15` beta header, and your platform has to accept that header. Even then, some cases still produce a cache miss, so check `cache_read_input_tokens` afterward.